The option to delete a storage destination, the entry through which Anthropic uses a customer-owned bucket in Enterprise Frontier Safeguards (EFS, beta), isn't open to every organization. Claude Platform on AWS blocks the delete as soon as any workspace has used that destination. Claude Platform permits it for an Amazon S3 bucket on one condition: Anthropic's records must show that the organization uses Claude for internal tools alone. If the delete isn't available, talk to your Anthropic account team before you remove Anthropic's access.